**When can the saved-up history finally be deleted?**

A real estate assistant generates valuation reports through async tools, calls that can send several results. One report was running when threshold compaction (beta, the `compact_20260112` edit on the Claude Messages API) summarized the chat, so the app kept all messages before the `compaction` block. The report has since finished, and the developer wants a shorter message list.

The call ending is not the signal. Wait for a later `compaction` block that meets two conditions: it has a summary, and no call was running at it, meaning no call's latest `tool_result` before it has `status: "running"`. At that point, every message before the later block can be dropped.

One side effect needs attention. Dropping those messages also undoes any `tool_addition` or `tool_removal` block among them, so check for such blocks before deleting.